A finance controller at a consulting firm tracks what each Claude add-on costs to use. In December she finds that the reported amount for a skill made outside Anthropic is smaller than she expected, and she considers lowering its budget.

A statement from Anthropic bears on that decision. In its Nov 20, 2026 announcement of a session-counting change, Anthropic said that the Claude Enterprise Analytics API can leave out some spend for skills Anthropic didn't make. As a result, some skill spend figures that the API reports can be lower.

The controller's smaller number may therefore reflect spend that the API omitted, and it doesn't by itself show that staff used the skill less. Anthropic directed readers to the release note for each field that changes, which is where she can check the fields behind her report.